**Preparing a Python notebook to run LlamaIndex with Claude and Hugging Face embeddings**

Running a basic retrieval-augmented generation (RAG) pipeline on LlamaIndex, with Claude as the LLM and a Hugging Face model for embeddings, begins with three installs: the LlamaIndex library, its Anthropic LLM package and its Hugging Face embeddings package. The Claude Cookbook notebook "RAG pipeline with LlamaIndex", dated March 1, 2024, handles this in its installation step by running the following commands:

```python
%pip install llama-index
%pip install llama-index-llms-anthropic
%pip install llama-index-embeddings-huggingface
```

The package names are therefore `llama-index`, `llama-index-llms-anthropic` and `llama-index-embeddings-huggingface`.